Removing a transcript is a step the developer takes; until that deletion happens, the transcript stays. This is how sessions work in Claude Managed Agents (beta), where each session is a stateful resource. As for eligibility, Managed Agents does not qualify for ZDR, meaning zero data retention. Two conditions together form the lone carve-out: the Managed Agents setup is self-hosted, and it operates under Legacy ZDR.